Devon, a systems administrator at a utility company, is drafting a rollout checklist for putting Claude Desktop on third-party (3P) onto a network sealed off from `downloads.claude.ai`. The offline installer is the right package, and deploying it starts with checking the system requirements. Four steps follow.

1. From a connected machine, download the installer from the platform's download URL. For Linux, also download the package's signature and check it.
2. Turn off automatic updates by setting `disableAutoUpdates` to `true`.
3. Turn off or mirror the model catalog: set `modelCatalogEnabled` to `false`, or point `modelCatalogUrl` at a mirror inside the network.
4. Bring the installer across the network boundary with the company's usual software-distribution process.